**Q: I've run IT operations for years, and I heard that Claude agents in HCLTech's AI Force will make all changes with no engineer involved. True?**

That is not how Anthropic described it. Its October 21, 2026 announcement said HCLTech would integrate Claude and Claude Code into AI Force, the platform HCLTech uses to run IT services for clients, with policy guardrails and exception handling. The work was described as split: agents handle the routine work, and HCLTech engineers oversee high-impact changes. This fits the announcement's statement that HCLTech was designing each place where it brings in Claude with guardrails and human review.